**To change an existing memory store in the Claude API beta, I assumed I'd send PUT or PATCH. Is that how it works?**

It isn't. The Claude API beta reference updates a memory store with POST. A single store lives at `/anthropic/v1/memory_stores/{memory_store_id}`, and three methods apply to that path:

```
GET /anthropic/v1/memory_stores/{memory_store_id}
POST /anthropic/v1/memory_stores/{memory_store_id}
DELETE /anthropic/v1/memory_stores/{memory_store_id}
```

GET is Retrieve a Memory Store, POST is Update a Memory Store, and DELETE is Delete a Memory Store. In each case, replace `{memory_store_id}` with the identifier of the store you want to read, change or remove.